Lighthouse, Carta Healthcare's clinical data abstraction platform, uses Claude to reason across clinical documentation and extract data for patient registries. One of the company's clinical abstractors, the trained specialists who read charts and apply clinical judgment where a record isn't clear, described the platform in these words: "Lighthouse doesn't replace my judgment. It enhances it." Anthropic published the remark on April 8, 2026, without naming the abstractor.